**Pattern: let the response header decide what a transparency log client keeps**

Responses from the Access Transparency transparency log endpoints (beta, under `/v1/compliance/transparency_log/` in the Compliance API) fall into two caching classes. Full tiles of hashes and full entry bundles never change and are marked `private, max-age=604800, immutable`. Partial tiles, checkpoints, proofs, keys, errors and all other responses are marked `private, no-store`. This TypeScript helper follows the header instead of guessing from the path:

```typescript
const BASE = "https://api.anthropic.com/v1/compliance/transparency_log";

function makeClient(apiKey: string) {
  const cache = new Map<string, { body: ArrayBuffer; expires: number }>();
  return async (path: string): Promise<ArrayBuffer> => {
    const hit = cache.get(path);
    if (hit && hit.expires > Date.now()) return hit.body;
    const res = await fetch(BASE + path, {
      headers: { "x-api-key": apiKey, "anthropic-version": "2026-10-21" },
    });
    if (!res.ok) throw new Error(`HTTP ${res.status}`);
    const body = await res.arrayBuffer();
    if (res.headers.get("cache-control")?.includes("immutable")) {
      cache.set(path, { body, expires: Date.now() + 604800 * 1000 });
    }
    return body;
  };
}
```

The map lives inside one client with one Compliance Access Key. That placement matters, because only the requester may cache these responses. Both header values contain `private`, responses carry `Vary: x-api-key`, and a shared cache must not be placed in front of the endpoints.

Under this helper, `/keys` always reaches the network, which suits a verifier that fetches the key set on each run. The other permitted design holds the key set locally and calls `GET /v1/compliance/transparency_log/keys` again when a signature carries a `key_hash`, the 4-byte key selector, that it does not hold. That trigger is needed because Anthropic can add a signing key beside the current one, and `log_keys` lists such a key after it has started signing.